The proxy and cloudflared, two components of the MCP tunnel stack on Claude Platform (research preview), should have their network reach limited to the destinations listed in the MCP tunnel network requirements. Kubernetes deployments enforce the limit with NetworkPolicy, while Docker Compose deployments use host firewall rules. A similar restraint applies to each MCP server behind the tunnel, which should expose only the tools and data its purpose requires.